**First day of our switch to keyless Claude API auth: the federation rule exists, yet `ant auth status` names the API key. Did I misconfigure something?**

That output is expected at this stage. A no-downtime migration to Workload Identity Federation begins by configuring federation in parallel with the static key: you set up the issuer, service account and federation rule, confirm that the rule matches your workload's identity token, and leave `ANTHROPIC_API_KEY` in place for now. The key outranks the federation tiers in the Anthropic SDK's precedence chain, so `ant auth status`, run from inside the workload, still reports it as the winner. The result should change only after the next step, when you unset the key wherever it is injected.